**If an answer is on the right topic, does the judge in the Claude Cookbook's RAG evaluation let it pass?**

No. In the recorded end-to-end evaluation of the Retrieval Augmented Generation guide (July 2, 2024), staying on topic was not enough for the Claude 3.5 Sonnet judge. It marked a Generated Answer incorrect when it missed the key distinction in the reference Correct Answer and made other claims instead.

The case was a question on how Claude 3-era Opus and Sonnet handle missing information. The reference said Opus tends to ask the user while Sonnet tends to infer values. The Generated Answer discussed chain of thought, transparency and ambiguous queries, and brought in Claude 3 Haiku, which the judge called irrelevant. The verdict was `<is_correct>false</is_correct>`.